The team behind a travel-itinerary planner carefully stopped editing its opening prompt and now appends new rules as `role: "system"` entries in `messages`. Long sessions cost just as much as before, and each request is billed for the whole history at the normal rate.

Their requests never ask for caching. Prompt caching in the Claude API is opt-in: when a request has no `cache_control` field, nothing is cached and the full conversation is charged at the regular input token price every time. A request opts in through automatic caching, using the top-level field, or through an explicit breakpoint. The automatic form in Python, where `history` is the app's message list:

```python
client = anthropic.Anthropic()

response = client.messages.create(
    model="claude-opus-5-6",
    max_tokens=1024,
    cache_control={"type": "ephemeral"},
    messages=history,
)
```

The conversation must also reach the minimum cacheable prompt length.